To give sellers their Salesforce accounts, opportunities, and pipeline in Claude, admins do two things. One is making the Salesforce connection, which is done a single time for the whole organization. The other is selecting the groups that will get the plugin. Anthropic's changelog entry of September 15, 2026 describes this setup for the beta of Salesforce in Claude.